In early July 2026, a freight-forwarding company had Java, PHP and C# services listing memories from Claude Managed Agents memory stores. The team upgraded them on different days and wanted to know which upgrade would change the listing behavior.

The deciding factor was the beta header that each SDK attached. As of July 2, 2026, these versions sent `agent-memory-2026-07-22` on all memory store calls instead of `managed-agents-2026-04-01`:

| SDK | Version |
|---|---|
| C# | 12.35.0 |
| CLI | 1.16.0 |
| Go | 1.56.0 |
| Java | 2.48.0 |
| PHP | 0.36.0 |
| Python | 0.116.0 |
| Ruby | 1.55.0 |
| TypeScript | 0.110.0 |

For this team, Java 2.48.0, PHP 0.36.0 and C# 12.35.0 marked the switch. A service that passed `betas` explicitly on memory store calls needed the old value replaced rather than a second one added, since sending both headers returns a `400` error.